The Mintlify plugin, listed in the Claude plugin marketplace, gives Claude direct access to a user's Mintlify project. The connection runs through Mintlify's MCP server. Over it, Claude can read the project's content and edit that content directly. This access comes alongside the plugin's reference knowledge of the Mintlify platform.